**Checking Zoom rate-limit status from a response**

To see where an integration stands against Zoom's REST API rate limits, a developer can inspect the headers of a response. The common-errors reference of the Zoom plugin, part of Anthropic's knowledge-work-plugins repository, suggests this check alongside its handling of 429 Too Many Requests. The two headers it names are `X-RateLimit-Remaining` and `X-RateLimit-Type`:

```javascript
const remaining = response.headers.get('X-RateLimit-Remaining');
const type = response.headers.get('X-RateLimit-Type');
```